Refreshing a session summary in the Claude Cookbook's instant compaction recipe (Anthropic Python SDK) does not resend the whole conversation. Claude receives the turns added since the previous summary, followed by a user message combining the `SESSION_MEMORY_PROMPT` compaction instructions, the existing memory and a request to return all of it with updates. As written, this request is uncached. A developer who wants prompt caching swaps the new messages for the full history wrapped by the `add_cache_control` helper, which places `cache_control` on the last user message. The method involved is `_update_session_memory`.

```python
# As written (no caching)
messages = new_messages + compaction_update_messages
# With prompt caching
messages = add_cache_control(self.messages) + compaction_update_messages
```